Tom is meeting Robert Harrington about his retirement account only, and a report that blended in the rest of the family's money would be the wrong report. The alts-brief skill in Anthropic's Claude for Financial Advisors plugin addresses this with what it calls "identity grain": the level of entity the advisor is asking about. Alternative investments are frequently held below the household, in an IRA, a trust, a single person's name or one named account. The skill therefore tells Claude to take the advisor's grain literally. "the Harrington IRA," "the Whitmore Trust," "Robert Harrington," and "the Northgate account" each mean that entity and not the whole household. Claude is instructed not to silently widen a named account up to its household, and not to narrow a household down to one account. Tom names the IRA to get the IRA.